The portfolio-rebalance-review skill in Anthropic's Claude for Financial Advisors plugin handles saved-portfolio matches on the analytics platform in two ways. With exactly one current match, Claude is told to say which one it is using and carry on, since nothing is saved and nothing needs asking. With several plausible candidates, or one predating the review period, Claude shows each by name and date and asks whether to analyze one, save a new one from today's holdings, or leave the analytics out. The save option states that it can't be deleted and that picking it is the advisor's OK.